To have a folder appear already chosen as a chip on the new-task page of Claude Desktop on 3P (third-party), with no trust prompt, an administrator sets `isDefaultSelected` on that folder's entry; the user is still free to remove it. Whether Claude may change the folder or only view it depends on a second optional attribute, `mode`, whose values are `rw` and `ro`. The folder itself, together with all its subfolders, is identified by an absolute path in `path`, the only required attribute. These three attributes make up one object in the `allowedWorkspaceFolders` array.

```json
{"path": "~/reference", "isDefaultSelected": true, "mode": "ro"}
```